**Questions and answers on validation in Anthropic's Founder's Playbook**

*What is a founder trying to achieve in the Idea stage?*
Anthropic's playbook for AI-native startups names research-oriented validation as the main goal. Before committing resources to building, the founder assembles solid evidence that a real problem exists and that the proposed solution addresses it effectively.

*Why spend time on validation when tools can build so quickly?*
The playbook cites a figure from before the era of agentic coding: 42% of startups failed because they built something nobody wanted. It expects that rate to rise, because agentic coding tools like Claude Code have drastically shortened the path from an idea to a product.

*What tends to go wrong?*
Three challenges are listed: mistaking building for validating, premature scaling and loss of objectivity. The playbook says this stage holds the most consequential mistakes of the startup journey, and that the majority of its challenges come from moving faster than one's understanding justifies.

*How does a founder know the stage is over?*
Three questions all need a yes. The problem must be real and specific. The solution must address the actual problem that validation revealed, which is not always the one first assumed. There must also be enough signal to justify building.

*Does "enough signal" mean being sure?*
It does not. According to the playbook, a founder will never have certainty at this stage, and waiting for it is its own failure mode. What is needed is enough qualitative evidence to make committing to an MVP (minimum viable product) a reasoned decision rather than an act of faith.